**Seeing the paths of a read-only Claude Tag credential**

*My understanding is that I can get any Bundle credential's paths by reading the credential through the Claude Tag API. Does that hold for read-only credentials too?*

No. A read-only Claude Tag credential's paths appear only in claude.ai, so that is where you need to look at them.

For other credentials, reading the credential is how you get the current path text. The Activity Feed isn't a workaround in either case. A credential's rule events, `ccr_agent_proxy_rule_created` and `ccr_agent_proxy_rule_updated`, describe the hosts and paths that get the credential, but they carry `path_pattern_count`, a number, and never the text of a path prefix or path pattern. The Claude Tag API is in beta and available to Claude Enterprise organizations only.